Consider a code-review assistant built on Claude Managed Agents. Its persona comes from a system prompt, and its capabilities come from a chosen model plus tools, MCP servers and skills. All of those settings are stored together in one object that persists and is versioned, and that object has to be created before the first review session can begin. The object is called an Agent, and it is created and served through the `/v1/agents` endpoint.